An analyst at a fund administrator, Mei, has received an onboarding packet from a new investor. Before any rule can be checked, she needs the contents pulled out of the documents and sorted into consistent fields, and she wonders where to begin.

In the KYC Screener plugin on the Claude marketplace, the starting point is the `kyc-doc-parse` skill. According to the plugin's listing, it parses an investor or client onboarding packet into structured KYC fields, where KYC means "know your customer". The fields cover five areas: identity, ownership, control, source of funds, and document inventory.

The listing says to use `kyc-doc-parse` as the first step of KYC screening. The order matters because another skill in the plugin, `kyc-rules`, works on a parsed onboarding record and is meant to come afterward. Mei therefore runs `kyc-doc-parse` on the investor's packet first.